The cold-start-interview skill of the `legal-builder-hub` plugin (anthropics/claude-for-legal) caps each turn at 2-3 answerable prompts, and subparts count toward that cap. One question with 5 subparts is treated as 5 questions. The skill's test is whether the user can answer without scrolling; if the questions do not fit on one screen, there are too many. Where possible, Claude is to prefer structured tap-through questions.